**`notifications/resources/list_changed` versus `notifications/resources/updated`**

These two Model Context Protocol (MCP) 2026-07-28 notifications both go from server to client and both depend on `subscriptions/listen`, but they report different events. `notifications/resources/list_changed` means that the list of resources the client can read from has changed, and the client requests it with the `resourcesListChanged` filter field. `notifications/resources/updated` means that a particular resource has changed and may need to be read again, and the client opts in per resource with the `resourceSubscriptions` field.